A visiting clinician-scientist has seen the list of tools in her new assistant but is unsure what to ask first.

The final step of the `start` skill in Anthropic's bio-research plugin (repository anthropics/knowledge-work-plugins) tells Claude to ask what she is working on today and suggest five starting points:

1. Literature review: "Search ~~literature database for recent papers on [topic]"
2. Analyze sequencing data: "Run QC on my single-cell data" or "Set up an RNA-seq pipeline"
3. Drug discovery: "Search ~~chemical database for compounds targeting [protein]" or "Find drug targets for [disease]"
4. Data standardization: "Convert my instrument data to Allotrope format"
5. Research strategy: "Help me evaluate a new project idea"

Names starting with `~~` are placeholders for tools. Claude is then told to wait for her response and guide her to the appropriate tools and skills.